**Execution policy and `.ps1` status line scripts in Claude Desktop on 3P**

The execution policy set by Group Policy affects whether a `.ps1` script can serve as the status line program for Claude Desktop on third-party (3P) on Windows. The status line is one line of your organization's text above the message box. If Group Policy allows only signed scripts, sign the `.ps1` file with a certificate that each device trusts, and add that certificate to each device's Trusted Publishers store. If Group Policy turns scripts off, use a `.cmd` or `.exe` file instead.